**A slow Claude API call is cut off and resent from Python**

A non-streaming request that is dropped and then sent again, with no reply in between, matches a known behavior of the Anthropic Python SDK. It happens when the Claude API request takes longer than the client is configured to wait. The client itself closes the connection and starts a retry. The setting that defines this wait is the `timeout` option, 10 minutes unless changed.